**Q: I'm new to Reddit ads. People tap my ad on their phones but then don't convert. Can the Reddit Ads Optimizer plugin look at the page they land on, or only the ad itself?**

It can look at the page too. Reddit Ads Optimizer – Automations.app, a plugin in the Claude marketplace, has a skill called reddit-ads-landing-page. That skill reviews mobile ad destinations, meaning where the ad sends someone on a phone. It also reviews promise match, which is whether the destination lines up with what the ad promised, and conversion friction, the things that get in the way of converting. The skill is read-only, so it reviews the page without editing it.